The general counsel of a manufacturer has a department buried in supplier agreements, and she wonders whether AI contract tools are mainly a law-firm purchase or whether company lawyers like hers use them too. Anthropic's case study of Spellbook, maker of Claude-powered contract review agents, reports that in-house legal teams, the lawyers who work inside a business, are adopting Spellbook fastest. The reason given is that every contract they automate makes the businesses they support faster. Spellbook CEO Scott Stevenson said of these teams, "They were just waiting for something that actually worked."

Volume is part of the background, as in-house teams see thousands of contracts flow through them every year. Spellbook's playbooks serve that load. A team codifies how it reviews master service agreements and NDAs, what it negotiates and what it concedes, and the agents apply that standard to every contract that follows.